At least 1 month before screening is the example lead time for highly effective contraception in females of reproductive potential, who also agree to keep using it while in the study and for a number of weeks, left as a placeholder, after the intervention ends. For males of reproductive potential, the sample wording is "use of condoms or other methods to ensure effective contraception with partner." Both are items 7 and 8 of the customizable example inclusion list in the NIH/FDA protocol template of Anthropic's clinical-trial-protocol skill (anthropics/healthcare).